Before a planning meeting, a solutions architect at a logistics company needs to list the basic ways her team could connect its dispatch software to Zoom Phone.

The `build-zoom-phone-integration` skill in the partner-built Zoom plugin, found in Anthropic's knowledge-work-plugins repository, names three such ways and calls them integration surfaces. The first is Smart Embed, which is an iframe plus postMessage. The second is REST plus webhooks. The third is URI launch, using `callto`, `tel`, `zoomphonecall` or `zoomphonesms`.

The skill ties each surface to a need: Smart Embed for embedded softphone behavior in a web app, REST and webhooks for call records, analytics or automation, and URI schemes for click-to-dial or SMS launch from an external UI. In its lifecycle pattern, choosing the surface is step three, after account prerequisites and the OAuth app.